Anthropic Sandbox Runtime (srt) gives its read rules and its write rules opposite precedence, and it does so intentionally. For reads, `allowRead` overrides `denyRead`. For writes, `denyWrite` overrides `allowWrite`. The result is that a user can carve a readable region out of a denied area, and can also carve a protected region out of a writable area.